Someone working in Claude who needs to rank buyers and champions through AI prospecting, add verified emails and phone numbers to contacts, put together account research briefs, source accounts within their territory, or analyze community sentiment and intent can do each of these through one marketplace connector. That connector is Onfire, offered by the AI revenue-intelligence platform of the same name.